# Decision Guide: Token, Network or Timing in a Zoom Windows Meeting SDK App

Three questions from the Zoom plugin's Windows Meeting SDK authentication guide (the plugin is partner-built and lives in Anthropic's knowledge-work-plugins repository) help sort out where a problem lies.

**Is the token in doubt?** The SDK authenticates Meeting SDK apps with a JWT, or JSON Web Token. The guide suggests logging two things about it: `jwt_token.length()` and a preview from `jwt_token.substr(0, 30)`, which covers the first 30 characters. Its sample output reports a length of 358 and a preview reading `eyJhbGciOiJIUzI1NiIsInR5cCI...`, so the token there opens with `eyJ`.

**Is the connection in doubt?** Testing the network is the last of the guide's troubleshooting steps. The test belongs before the `SDKAuth` call, which submits the token, and consists of trying to access zoom.us or checking the internet connection.

**Is a controller pointer null or bad?** Controllers are the objects returned by `GetMeetingAudioController()`, `GetMeetingVideoController()` and `GetMeetingChatController()` on the meeting service. Whether they can be used depends on the meeting status delivered to `onMeetingStatusChanged`:

| Point in the meeting | Available? | Detail |
|---|---|---|
| Before `MEETING_STATUS_INMEETING` | No | The getter returns `nullptr` |
| After `MEETING_STATUS_INMEETING` | Yes | Safe to use |
| After `MEETING_STATUS_ENDED` | No | Pointers are invalid |

A `nullptr` from one of these getters is a reason to check whether the in-meeting status has arrived yet. A pointer kept from earlier is not valid once the meeting has ended.